To see what happens with another audience, a Keycloak administrator serving a self-hosted Claude Managed Agents deployment edits the value that each client scope's **Audience** mapper holds in **Included Custom Audience**, which is the MCP server's URL. The edit goes into all scopes, not one. A tool call from the test agent then has to leave `did not accept` in the deployment log of its session. That URL change is how a Keycloak realm for workload authorization grants covers the test with another audience.